Anthropic's canvas-design skill, kept in the anthropics/skills repository, defines the design philosophy that Claude writes as "an aesthetic worldview to be expressed through design." Its essential principles add that ideas communicate through space, form, color and composition rather than through paragraphs. Text, under the same principles, is sparse and essential-only, is never lengthy, and is integrated into the work as a visual element.